**Tool use shipped together with Claude 3.5 Sonnet, right? I've been listing both under June 20, 2024 in my timeline.**

Your timeline merges two separate events. Tool use became available on May 30, 2024, and Claude 3.5 Sonnet became generally available on June 20, 2024, three weeks later. These dates appeared in the evaluation data of the Claude Cookbook's retrieval augmented generation guide, published July 2, 2024.

Giving only the June date was counted as an error in that guide's recorded run. A generated answer stated June 20, 2024 for Claude 3.5 Sonnet and never mentioned May 30 for tool use, and the Claude 3.5 Sonnet judge marked it incorrect because the question covered both. Put tool use on its own row, ahead of the model release.